# Briefing: design choices in the Zoom plugin's meeting webhook example

**What it is.** Step 3 of "Meeting Details with Event Subscription", a use case in the partner-built Zoom plugin (repository anthropics/knowledge-work-plugins), is a Node.js server for Zoom meeting webhooks. It is built on Express with `express.json()` and the `crypto` module, accepts events at `POST /webhooks/zoom`, and listens on port 3000.

**Configuration.** The webhook secret is read from the environment variable `ZOOM_WEBHOOK_SECRET`.

**Signature check.** The server builds the string `v0:${timestamp}:${JSON.stringify(req.body)}`, where the timestamp is the `x-zm-request-timestamp` header. It computes the HMAC-SHA256 hex digest of that string with the secret and prefixes `v0=`. The result must equal the `x-zm-signature` header.

**Storage.** Meeting state lives in memory, in a JavaScript `Map` keyed by meeting ID. The code itself warns that this should be replaced for real deployments:

```javascript
// Store meeting state (use database in production)
const meetingState = new Map();
```

**Dependence on existing state.** The handlers for `meeting.ended`, `meeting.participant_joined` and `meeting.participant_left` look the meeting up in that `Map` and act only if they find it. When the entry is there, `meeting.ended` sets the status to `ended`, stores `end_time` and `duration` (in minutes) from `payload.object`, and starts post-meeting processing. When it is missing, none of that happens.

**Error handling.** An exception in an event handler does not change the HTTP status. The endpoint answers 200 anyway so that Zoom does not retry, and it logs the error so that someone can investigate it.